When a Skill's instructions point Claude to a file that is absent from the Skill's own directory, the Skill cannot work properly alone. Enterprise evaluation of Agent Skills files this failure under isolation behavior. A different fault appears when the Skill switches on for unrelated requests, such as any passing reference to a spreadsheet during a conversation about data. That fault belongs to triggering accuracy, which covers both activating when relevant and staying idle otherwise.